A lecturer preparing a careers talk for computing students wants an example of how daily work changes for new and experienced developers once AI agents arrive. Anthropic's Satispay case study offers one from the Italian payment network. It reported that with Claude, Satispay's senior engineers spent more of their time on architecture, and early-career engineers worked with far more independence on a codebase that used to slow them down. The team was planning to ship roughly 50% more features in the first half of the year; that figure was a plan, not a measured result. Chief Technology Officer Fabio Rapposelli described the shift: "We're moving to a model where the engineer becomes an engineering manager of agents." He added that individual engineers were "operating above their years because the agents close the gap."